A chemistry teacher receives a tiered plan built on assumptions, then remembers the stack of exit slips from Thursday in her bag. Would those change anything?

They can sharpen it. After generating the default tiered plan, Anthropic's `k12-lesson-differentiation` skill (anthropics/k12-teacher-skills repository) has Claude ask: "Do you have any notes from the last lesson — observation notes, CER samples, or exit ticket results — that could tell me which misconception is active, or whether students could access the phenomenon but struggled to explain it?" CER samples are students' claim, evidence and reasoning responses. According to the skill's science reference, such notes can replace the assumed misconception with a confirmed one. They can also show whether students are stuck at the observation→representation step or the representation→explanation step, which shifts where the scaffold focuses. The reference says formative assessment data rarely inverts the default approach in science but meaningfully sharpens it.